**When a managed MCP server's `headersHelper` runs again in Claude Desktop**

Sixty seconds before credential expiry is the default point at which Claude Desktop re-runs the `headersHelper` of a managed MCP (Model Context Protocol) server. Administrators who need the helper to run earlier or later can change that margin with a whole number of seconds. The setting has existed since the 2026-07-14 release, v1.21459.0, as a subfield of each `managedMcpServers` entry, and its name is `headersHelperRefreshBufferSec`.